A client that refuses a tool call in a Claude Managed Agents session (beta, Claude API) can explain the refusal in up to 10,000 characters. The explanation goes in the optional `deny_message` field of the `user.tool_confirmation` event sent to `POST /v1/sessions/{session_id}/events`. A confirmation whose `result` is `"allow"` cannot carry this field, since it is only allowed with `"deny"`.

```json
{
  "type": "user.tool_confirmation",
  "tool_use_id": "<id of the agent.custom_tool_use event>",
  "result": "deny",
  "deny_message": "The order number does not match this customer."
}
```